**Group names are unique within an Anthropic organization, right? I was going to key a Terraform map on the `name` that `anthropic_rbac_group` returns.**

No, that assumption doesn't hold. In the Anthropic Terraform provider (`anthropics/anthropic`, public beta), the `anthropic_rbac_group` data source exposes `name` as a read-only String holding the name of the RBAC (role-based access control) Group, and uniqueness of that name is not enforced. More than one group can therefore carry the same name, and a map keyed on it could collide.

The `id` attribute, also a read-only String, is the ID of the RBAC Group. The data source itself looks groups up by ID through its required `rbac_group_id` argument, so `id` is the value to key on when you need to tell groups apart.